# Meeting Prep Agent template: questions for a platform team

**What does the agent do, and where is it published?**
It produces a briefing pack before every client meeting. The agent is named `meeting-prep-agent` and is part of anthropics/financial-services, an Anthropic repository on GitHub.

**Is it different from the Cowork plugin of the same name?**
The two have the same source. The directory `managed-agent-cookbooks/meeting-prep-agent` is the Managed Agent cookbook, aimed at the `POST /v1/agents` endpoint, while the `meeting-prep-agent` Cowork plugin is the form that analysts install.

**What has to be set before deployment?**
Three environment variables are exported first: an API key in `ANTHROPIC_API_KEY`, and two URLs in `CRM_MCP_URL` and `CAPIQ_MCP_URL`. The repository's deploy script is then run from the template's directory.

```bash
export ANTHROPIC_API_KEY=sk-ant-...
export CRM_MCP_URL=... CAPIQ_MCP_URL=...
../../scripts/deploy-managed-agent.sh meeting-prep-agent
```

**Which inputs does the template distrust?**
Client-provided documents and inbound emails are treated as untrusted. The template is split into three tiers named `profiler`, `news-reader` and `pack-writer`, and `news-reader` alone comes into contact with untrusted documents.

**Which tier reaches the CRM and CapIQ?**
Only `profiler` does. Its connectors are listed as "CRM, CapIQ (read-only)", and the other two tiers have none. The tools given to `profiler` are `Read` and `Grep`.

**Does the tier with connectors also touch client documents?**
It does not. The `profiler` tier is marked as not touching untrusted documents, so the tier connected to the CRM and CapIQ is separate from the one that handles client-provided material.